To talk with Claude while keeping your work in view inside VS Code, you need a conversation area placed beside your files. Anthropic provides this as a chat panel that appears alongside whatever you have open in the editor. The add-on that puts this panel into VS Code is the Claude Code extension.